A print shop's ordering assistant has a slow rush-quote tool that must be switched off once the daily cutoff passes. The developer's first idea is to delete the tool's definition in the middle of the conversation.

With async tools in the Claude Messages API, the way to stop Claude from calling a custom tool is different: keep the definition and withdraw the tool with a `tool_removal` block. A quote call made before the cutoff still accepts late results, those sent after its first result, once the tool is withdrawn.

The `tool_removal` block belongs to mid-conversation tool changes, which are in beta. On a model that lacks them, the assistant handles the cutoff in its replies. Each further call to the rush-quote tool gets a `failed` result stating that the tool is no longer available.